A person at a terminal who wants to manage a Claude Platform organization with a token, not a key, should know about one side effect first. Signing in changes the active CLI profile to `admin` in every shell, so clients elsewhere that follow the active profile can act as an admin until the profile is switched back. With the latest `ant` CLI installed, these commands yield the `org:admin` access token for the Admin API:

```bash
# An asterisk marks the active profile. Note it for later.
ant profile list

unset ANTHROPIC_API_KEY

ant auth login --profile admin --admin
export ANTHROPIC_AUTH_TOKEN=$(ant auth print-credentials \
  --profile admin --access-token)
```